**Q: My old notes say the IPv6 setting in Claude Desktop on 3P is `coworkVmIpv6Enabled`, but the key list leads with a different name. Which one is right?**

Your notes have the earlier name. In Claude Desktop on 3P (third-party), the key was called `coworkVmIpv6Enabled` before version 19.28495.0. Its current name is `workspaceVmIpv6Enabled`, and the app labels it "Enable IPv6 in the workspace VM" (VM meaning virtual machine). Only the prefix differs: `cowork` became `workspace`, while `VmIpv6Enabled` stayed the same.

The key sits in the Connection category and has the Admin Console badge, so it also works with an Admin Console deployment. Check which app version your machines run when you update a profile.